**Q: I've written specs for years and care about two things: how requirements get ranked and how metrics get framed. What does write-spec do for those?**

In the product requirements document (PRD) format of the write-spec skill, from Anthropic's product-management plugin (anthropics/knowledge-work-plugins), requirements fall into three categories: Must-Have (P0), Nice-to-Have (P1) and Future Considerations (P2). Each comes with acceptance criteria. Success metrics are divided into two kinds. Leading indicators are the ones that change quickly, and lagging indicators are the ones that change over time. The skill calls for specific targets on these metrics.